**Q: Am I right that the GL Reconciler's break-trace skill grabs the FX rate from the subledger record when it traces a break?**

Yes. In Anthropic's anthropics/financial-services repository, the second step of the break-trace skill's trace path is "Pull the subledger side". Claude uses the subledger MCP to fetch the transaction that matches the break row, a break being a disagreement between the general ledger (GL) and the subledger.

The foreign exchange (FX) rate used is one of the details fetched. The others are the trade id, the trade and settle dates, the counterparty and the source feed. Once this record and the GL posting are both in hand, the skill's third step lines them up, with FX rate and date among the attributes compared.